**Confirming that a prior authorization decision is complete**

Some completion checks on a prior authorization decision depend on the outcome. An approval needs a generated authorization number, a denial needs documented reasons, and a pended request, one awaiting more documentation, needs specific documentation requests. Four further checks apply whatever the outcome: a final decision has been determined, the provider letter has been generated, the decision file has been created, and every file has been written successfully. Together these seven items form the quality checklist that comes before completion of Decision & Notification, Subskill 2 of the Prior Authorization Review skill in Anthropic's anthropics/healthcare GitHub repository.